An ecologist, Wanjiru, attaches her bird survey files from Amazon S3 to an agent session. Her request to send a message succeeds, yet she suspects the files never arrived. She wants to know where a failure like that would show up.

The place to look is the session's `session.error` events. In a Managed Agents session on Amazon Bedrock (beta) that has an `s3_mount` or `s3_object` resource, `session.error` events report a failed mount or copy, or a `working_directory` that cannot be created. They can report other causes too, so Wanjiru should not assume every such event is about her files.

These events matter because, in such a session, a Send Events request succeeds even if the sandbox does not start. Wanjiru can read the session's events with List Events (`GET /anthropic/v1/sessions/{session_id}/events`) or Stream Events (`GET /anthropic/v1/sessions/{session_id}/events/stream`).